Amazon Bedrock, listed separately from Amazon Bedrock (bedrock-runtime), carries keep-tail compaction as a Messages API beta. Keep-tail compaction replaces older turns with a summary and sends the most recent turns after it unchanged. The models supported there are Claude Fable 5.1 and Fable 5, Claude Mythos 5.1 and Mythos 5, Claude Opus 5.5, Opus 5, Opus 4.8 and Opus 4.7, Claude Sonnet 5.5 and Sonnet 5, and Claude Haiku 5.5. The bedrock-runtime offering has a different list.